**MCP servers created by Workato customers**

Workato customers created over 800 custom MCP servers in eight months, according to Anthropic's case study on the company. MCP servers are the connections that give AI agents such as Claude access to business systems. Of that total, 150+ were created in the last month of the period alone, which the case study presents as evidence that customer adoption was accelerating rapidly.